Claude Opus 4.8 and Claude Haiku 5.5 each hold a unique place among the models that support async tools in Claude Managed Agents, a beta feature that lets the agent work while its tool calls run. Opus 4.8 is the only Claude 4-generation model listed, and Haiku 5.5 is the only Haiku model listed. Both are supported on the Claude API, Claude Models on Google Cloud (Anthropic managed), and Claude Platform on AWS.